A pub-quiz generator writes rounds from the model's own knowledge, with no reference material supplied. A host requests a round on events from August 2026, and the developer has to decide which Claude model handles it.

The number to compare is the reliable knowledge cutoff: the date through which a model's knowledge is most extensive and reliable. For Claude Fable 5.2 it is June 2026, which is also that model's training data cutoff. Claude Haiku 5.5 has the same June 2026 reliable knowledge cutoff. Claude Opus 5.6 and Claude Sonnet 5.6 both reach October 2026.

August 2026 falls after the cutoff for Claude Fable 5.2 and Claude Haiku 5.5, and before the cutoff for the other two. The round should go to Claude Opus 5.6 or Claude Sonnet 5.6, even though Claude Fable 5.2 is the higher-priced model.